**Using `tool_choice` type `auto` in place of a forced call**

`auto` is the default `tool_choice` type in the Claude API, and it is the starting point for replacing a forced call on Claude models that reject types `any` and `tool`. Combine it with one of three approaches. Asking for the tool in a `user` message steers Claude toward it, and your code should check that the call happened. Strict tool use keeps tool inputs schema-valid. Structured outputs put the response itself in a fixed JSON shape.